Writing `Canary:` in the notes counts for nothing; only a saved run does. The evidence is an XML file or raw log in `analysis/$system/equivalence/canary/<module>/` (`$system` being the system verified), whose failures are compared against those of the clean test run. It is produced on a copy of the module placed outside `modernized/` and `analysis/`, after one meaningful line is broken, for instance a comparison, a rounding mode or a threshold moved by one, and the covering tests are run. This is the canary step of `modernize-verify` in Claude Code's code-modernization plugin.